Checking an account balance, looking up pricing, managing webhooks and integrations, and searching product documentation are administrative jobs that come with running AI phone agents. Claude can do them for a ThunderPhone workspace through the ThunderPhone connector, whose tool list includes `create_webhook_endpoint`, `create_integration`, `create_mcp_server` and `get_billing_summary`. The documentation it searches is the ThunderPhone docs.